A data team lead at a retail chain wants colleagues to be able to ask business questions of an AI agent instead of filing report requests. While comparing vendors, she wonders whether any company has designed an analytics agent system specifically around Claude, and how much of such a product a team could realistically build with an AI coding tool.

Omni is one company that speaks to both questions. According to the description of its Code with Claude session, Omni built the best agentic harness for analytics, one tailored for and powered by Claude models. The word "best" is Omni's own claim, so she should treat it as the vendor's position. The same description says that 99% of the platform's code was written using Claude Code. Claude therefore plays two roles at Omni: its models power the analytics harness, and Claude Code produced nearly all of the platform's code.